`util/`, inside the fixtures of anthropics/anthropic-sdk-php (the Anthropic SDK for PHP), is a placeholder for an upcoming assertion-helper package. The package is to cover case discovery, capture parsing, and the deep-subset assertions that the primary tests will use. According to `fixtures/README.md`, its API is under design, and only a stub lives in the directory for now.